For the fourth time, Dmitri clicked to share his Claude Code session, and for the fourth time he read "This session can't be shared." He waited ten minutes, refreshed the page and tried once more, assuming it was a passing glitch.

Retrying does nothing here. Claude Code keeps certain cloud and Remote Control sessions from being shared at all, because they may hold content that recipients shouldn't see. A message like the one Dmitri got means the server refuses that session, so another attempt ends the same way. One example on Enterprise and Team plans is a cloud session that uses uploaded code. The reverse doesn't hold, though: a session the server does allow to be shared can still contain sensitive content, so it deserves a read-through before the link goes out.